Urgency and opportunity are the two themes in a pair of executive quotes on Anthropic's cybersecurity page. The opportunity view reads: "As we enter a phase where cybersecurity is no longer bound by purely human capacity, the opportunity to use AI responsibly to improve security and reduce risk at scale is unprecedented." It comes from Microsoft's Igor Tsyganskiy, EVP of Cybersecurity and Microsoft Research. The urgency view, that AI has crossed a threshold for protecting critical infrastructure "and there is no going back," belongs to Cisco's Anthony Grieco, SVP & Chief Security & Trust Officer.